Several organizations are represented in the work on interactive UIs over the Model Context Protocol (MCP). Anthropic is represented by Olivier Chafik as a Lead and Anton Pidkuiko as a WG Member. OpenAI's Max Stoiber and Google's Dominic Farolino are WG Members. The other two Leads are Ido Salomon of MCP-UI and Liad Yosef of MCP-UI / Ora. These six people make up the membership of the MCP Apps Working Group.